**Q: The StockPilot agent's system prompt went from 402 lines to 15. So most of those instructions turned out to be unnecessary and got deleted?**

No, the knowledge moved. In the measured decomposition from the StockPilot workshop (Code with Claude 2026), the inventory agent's 402-line system prompt became 15 lines plus 400 lines of skills. A skill is a set of instructions that the agent reads on demand. The workshop states the lesson this way: "The knowledge didn't shrink — 402 prompt lines became 400 skill lines." What differs is when those lines are in the agent's context.